# Questions from a team with Ruby, C# and Rust services

The team calls the Claude API from three languages and wants the tool runner, the beta SDK helper that automates the loop of tool calls and tool results.

**Can our Rust service use it?**

No tool runner exists in the Rust SDK. That service needs the manual loop, where it handles tool calls, tool results and the conversation itself.

**Our Ruby service must add a user message after the first turn. How?**

Create the runner with `client.beta.messages.tool_runner`, passing `model:`, `max_tokens:`, `max_iterations:`, `tools:` and `messages:`. Then step it:

```ruby
message = runner.next_message
runner.feed_messages({role: "user", content: "Also check Boston."})
runner.params.update(max_tokens: 2048)
runner.run_until_finished
```

The first call advances one turn and appends the assistant message and tool result to `runner.params[:messages]` before it returns. `feed_messages` expects a splat, not an array. The `update` call edits parameters in place, and the last line runs the loop to its end.

**In C#, can we check a tool result before Claude gets it?**

The C# runner offers no hook for that. You can still decide what an error says by throwing `BetaToolError` from the tool body. This fragment follows a `try` block that calls a weather service:

```csharp
catch (HttpRequestException ex)
{
    throw new BetaToolError($"Weather service unavailable: {ex.Message}");
}
```

Claude receives a `tool_result` with `is_error: true` and your content.

**We set `ANTHROPIC_LOG=debug`. Why did nothing change in Ruby or C#?**

Neither SDK reads that variable, and the same holds for Go and PHP. It applies to Python, TypeScript and Java. The Ruby and C# SDKs also don't log failed tools, so log the exception inside the tool function.